**Updating models and folders live in Claude Desktop 20.12914.0 or later**

To give users a new model list or another folder without interrupting them, send the change from the bootstrap server (the endpoint serving each user's Claude Desktop configuration) separately from anything that needs a restart; otherwise model and folder edits are held until that restart. From version 20.12914.0, the live edits are a new `inferenceModels` value, `false` for `artifactsSlidesEnabled` or `artifactsDesignEnabled`, and three folder edits: turning a folder writable, dropping the key entirely, or adding an entry that has neither `isDefaultSelected` nor `mode` `ro`. Those folder edits concern `allowedWorkspaceFolders`.